**When an organization can't add Bundle plugins through the API**

Not every Claude Enterprise organization can use the beta Claude Tag API to add a plugin to a Claude Tag Bundle, which is what equips Claude with tools in Slack channels and workspaces. An organization that stores its data outside the US is one such case. Before planning a pipeline that gives teams plugins, check whether your organization is affected, and keep in mind that a plugin taken out of a Bundle there might not be possible to restore. The term for this category is organizations with restricted changes.